The socat helpers that provide network bridging in a Linux sandbox need Unix sockets, and they start before the seccomp filter that blocks Unix socket creation is applied. They launch inside a sandbox that the outer bwrap (bubblewrap) has already created with filesystem, network and PID namespace restrictions. A wrapper holds the sequence until both helpers listen. These steps make up stage one of the two-stage process by which Anthropic Sandbox Runtime (srt) applies its seccomp filter.